Calling `$next` inside an Anthropic PHP SDK middleware (code that runs around each HTTP request) executes the remainder of the middleware chain and sends the request. The number of calls determines what the middleware does. One call forwards the request. No call means the middleware supplies its own response, a cached one for instance. Several calls send follow-up requests, which is how a custom retry is built.

```php
use Psr\Http\Message\RequestInterface;
use Psr\Http\Message\ResponseInterface;

$forward = function (RequestInterface $request, \Closure $next): ResponseInterface {
    return $next($request); // one call: forward the request
};
```